**How direct Claude, Claude Code, and Claude API users request CVP access**

Security professionals who get Claude, Claude Code, or the Claude API straight from Anthropic apply with the account they already hold. A newcomer first creates an Anthropic account and sets up billing. After signing in at portal.anthropic.com/programs, the applicant picks "Cyber Verification Program" among the listed programs, clicks "Apply," fills in the application, accepts the terms, and submits it. This is the Anthropic account path through the Verification Portal into the Cyber Verification Program (CVP).